**Is there a server-side way to strip fetched page bodies out of the JSON, or do I filter them myself?**

The Claude API can do it for some fetches. On `web_fetch_20260318` or later, set `response_inclusion` to `"excluded"`:

```json
{
  "type": "web_fetch_20260318",
  "name": "web_fetch",
  "response_inclusion": "excluded"
}
```

The setting targets agentic workflows with no use for raw page content. It drops the nested `server_tool_use` block together with its result block, but only where a completed code execution call in that same response consumed the fetch result. Direct fetches, and fetches from code execution calls that paused before finishing, still arrive in full. Token usage stays the same. Microsoft Foundry deployments hosted on Azure lack this option, as they support only `web_fetch_20250910`.